**Starting a remote session in one package of a big repository**

Jamal keeps a monorepo on his home workstation and starts sessions on it from a browser while travelling. He usually needs only the `billing` subfolder, so every session has begun with him telling Claude which directory he means.

He is using Remote Control, which he starts on the workstation in the repository's top folder:

```bash
claude remote-control
```

The Claude Code 2.1.339 release (December 7, 2026) added a folder picker for new Remote Control sessions at claude.ai/code. It starts a session in a subfolder of the folder that `claude remote-control` runs in, so Jamal picks `billing` when he creates the session. The picker requires Claude Code v2.1.334 or later, which he confirms on the workstation with `claude --version`.